**Q: Our repo mixes .tsx components with some .mjs and .cjs scripts. Will the TypeScript LSP plugin in Claude Code handle those, or just .ts?**

All three of those extensions are covered. The TypeScript LSP plugin for Claude Code supports all major TypeScript and JavaScript file types, and its marketplace listing on claude.com names eight of them: .ts, .tsx, .js, .jsx, .mts, .cts, .mjs and .cjs. That means your .tsx components and your .mjs and .cjs scripts are supported file types, as are ordinary .ts and .js files. The plugin adds a language server, a background program that analyzes code, and it activates automatically when you work with TypeScript or JavaScript files once it is installed.